**Q: I passed the same tools to the Claude Messages API in a different order, and the cache diagnostics reported a miss. They're the same tools, so isn't that a bug?**

It's expected. In `diagnostics.cache_miss_reason`, the type `tools_changed` means the request's `tools` differ from the previous request's, and reordering counts as a difference just as adding or removing a tool does.

Two neighboring reasons work the same way for other parts of the request. `system_changed` means the `system` parameter differs from the previous request's. `model_changed` is broader than its name suggests: it is reported when either `model` or `speed` differs, so you can see it even when the model name stayed the same. The previous request is the one that `diagnostics.previous_message_id` identifies.